**I'm accepting the ZDR terms purely for our Amazon Bedrock setup. That can't change anything for our Claude Platform workspaces, can it?**

It can, when two conditions both hold. If the Anthropic organization you're using for the Amazon Bedrock setup has Legacy ZDR, and that same organization serves end customers on Claude Platform, then accepting the terms switches on zero data retention (ZDR) on Claude Platform as well. The effect reaches every workspace that doesn't have 30-day retention.

ZDR may be offered only to eligible end customers on the models your terms cover. Check the organization for Legacy ZDR ahead of time, and if both conditions apply, separate the Claude Platform traffic before the admin accepts.